An internal dashboard at a freight-brokerage software company shows a `404` each time the operations team requests an enrollment link, the link an end customer uses to apply to Anthropic for zero data retention (ZDR). The developer suspects a broken client library and considers rewriting the call.

On Claude Platform, the checks for this error concern the ID and the account setup. First, confirm that the user profile ID is right. If it is, check that the Platform Zero Data Retention terms were accepted in the Verification Portal and that the organization is set to **Customer use**. Access can take a few minutes, so if either was done just now, wait and try again. If the `404` continues, the company asks its account team.